**Q: I'm a tenant admin in Claude for Government. Do I have to switch to the tenant view before Ask Claude has any tenant-level context?**

No. For tenant administrators, Ask Claude gets the extra context in either view of the admin portal, organization admin or tenant. On top of what every administrator's questions carry (your role and the open organization's name and saved settings), Claude is also given three things:

- The names of your organizations
- The tenant's saved settings
- Other organizations' settings where they differ from the tenant's

A question about how one organization's configuration departs from the tenant's can therefore be asked from either view.